After an Enterprise-plan administrator shares the company's plugin catalog through the **Marketplaces** page in **Organization settings** on claude.ai, nine of ten plugins appear. The tenth, a linting helper, shows an error beginning `Plugin contains a top-level bin/ directory`.

Organization sync, available on Team and Enterprise plans, rejects any plugin that has a `bin/` directory at its top level and carries on syncing the rest of the marketplace, which is why only one plugin went missing. The plugin's author should move the executables into another directory, such as `scripts/`, and update the plugin's hooks or MCP server configs to point at the new location:

```
${CLAUDE_PLUGIN_ROOT}/scripts/<name>
```

Here `<name>` is the executable's file name.